When part of the Model Context Protocol (MCP) is retired, SDK authors and implementers need a predictable timeline for planning their migrations. Providing one takes several pieces: defined states for each feature (Active, Deprecated, Removed), criteria and a procedure for changing state, a minimum period between deprecation and removal, and required documentation at every transition. These pieces come from SEP-2596, created 2026-04-17, which tracks individual specification features independently of the revision lifecycle that the specification document itself follows.